# Worked example: undoing a bad refactor mid-stream in Python

Suppose a Python app built on the Claude Agent SDK asks the agent to refactor an authentication module, and you want the files back the moment something looks wrong. File checkpointing supports this: every prompt that starts a turn is a checkpoint, and its message UUID is a restore point for files changed through the Write, Edit and NotebookEdit tools.

The "checkpoint before risky operations" pattern holds one value, the newest checkpoint UUID, and replaces it whenever another prompt starts a turn. The last safe state is then ready for an immediate rewind.

```python
import asyncio
from claude_agent_sdk import ClaudeSDKClient, ClaudeAgentOptions, UserMessage


async def main():
    options = ClaudeAgentOptions(
        enable_file_checkpointing=True,
        permission_mode="acceptEdits",
        extra_args={"replay-user-messages": None},
    )
    safe_checkpoint = None

    async with ClaudeSDKClient(options) as client:
        await client.query("Refactor the authentication module")

        async for message in client.receive_response():
            if (
                isinstance(message, UserMessage)
                and message.uuid
                and message.tool_use_result is None
                and message.parent_tool_use_id is None
            ):
                safe_checkpoint = message.uuid

            if your_revert_condition and safe_checkpoint:
                await client.rewind_files(safe_checkpoint)
                break


asyncio.run(main())
```

The first `if` filters the stream. User messages that carry tool results have UUIDs too, and those aren't checkpoints, so the code accepts a `UserMessage` only when it has a `uuid` and both `tool_use_result` and `parent_tool_use_id` are `None`.

The second `if` is yours to finish. Nothing defines `your_revert_condition`; swap in a real check, such as error detection, a validation failure or user input, before you run the script. When it fires, `rewind_files()` runs inside the `receive_response()` loop and `break` ends the loop.

Only files are restored, and the conversation stays intact. Subagent edits aren't tracked, and Bash changes are undone only for files that a tool such as Write or Edit had modified in the main conversation.